**New to this! Our startup has a writing tool and a feature that makes videos from a description, both using Claude. Does "promptable" only apply to chat apps?**

It applies more widely than chat. On Claude Platform, an offering built on Claude is classified as promptable or non-promptable by what its end customers can do, and typical versions of both your products are promptable.

An open-ended drafting tool is promptable: end customers request a document, direct edits to any part of it, and get text on any subject they steer it to. A video generator is promptable as well: end customers describe any scene and receive a video of whatever they described. If your versions restrict customers more than these typical ones do, classify each by its actual capabilities.